**Counting rescued requests correctly**

A dashboard that counts how many refused requests ended in an answer from another model has to tell an attempt apart from a success. On the Claude Messages API, the attempt leaves a `fallback_message` entry in `usage.iterations`. Success shows in `stop_reason`, where any value other than `refusal`, for instance `end_turn`, means the fallback model answered. A response belongs in the count only when both conditions hold. These signals come from server-side fallback (beta `server-side-fallback-2026-07-01`).